# The 10-minute mark for non-streaming requests

A non-streaming request asks the Claude API for a complete message and waits for it. In the Anthropic Python SDK, the figure of 10 minutes governs such requests in two separate ways.

The first is the default timeout. Unless told otherwise, the SDK lets a non-streaming request run for 10 minutes. The `timeout` option replaces that value at either of two scopes:

```python
from anthropic import Anthropic

client = Anthropic(timeout=20.0)  # 20 seconds, all requests

client.with_options(timeout=5.0).messages.create(  # this request only
    max_tokens=1024,
    messages=[{"role": "user", "content": "Hello, Claude"}],
    model="claude-opus-5-6",
)
```

Exceeding the timeout results in `APITimeoutError`. Timeouts belong to the errors that the SDK retries, so with default settings a timed-out request is retried twice.

The second is a check based on expectation. If the SDK expects a non-streaming request to last longer than approximately 10 minutes, it raises `ValueError`. Two changes disable this error: passing `stream=True`, or overriding `timeout` at the client or request level.

The two mechanisms interact. Both settings in the code above override `timeout`, so the `ValueError` no longer appears for these calls, even though the limits are shorter than the default. The underlying risk remains. A non-streaming request whose expected latency is longer than its timeout ends with the client closing the connection and retrying without receiving a response.